Before adding a new tool to the lab's setup, a graduate student in ecology wants to know exactly what he would be getting. He found a plugin for repeating the processing steps on his field-survey data, and he is reading its page to see what comes with it. The plugin is Recipe360, in the Claude marketplace, and its "What's included" list has two entries whose names differ only in capitalization. The first, Recipe360, is marked "Runs on your computer." The second, written in lowercase as recipe360, runs a person's repeatable data workflows through Recipe360. The listing calls these workflows recipes. So the capitalized item is the part that runs on his machine, and the lowercase item is the one described as running his recipes through it.